A desktop screenwriting app written in Java lets each writer paste their own Claude API key into a settings screen. The key arrives while the app is running, so the code holds it as a string and must use exactly that key for the writer's requests.

The Anthropic Java SDK's client builder accepts an explicit key through `.apiKey(...)`:

```java
import com.anthropic.client.AnthropicClient;
import com.anthropic.client.okhttp.AnthropicOkHttpClient;

AnthropicClient client = AnthropicOkHttpClient.builder()
    .apiKey("your-api-key")
    .build();
```

The app passes the value from its settings screen where the placeholder stands. This form is meant only for cases where a specific key must be injected, as it must here. For ordinary local development the preferred route is `AnthropicOkHttpClient.fromEnv()`, which resolves credentials from the environment and avoids a hardcoded key.